**Q: Am I right that the safety warnings come first in Claude for Manufacturing's morning pulse, even on a run where a check fails?**

Yes. The morning-plant-pulse skill tells Claude to lead the reply and the page, on every run, with the `safety:` lines its compute engine prints, word for word without the prefix, even when a check fails. For a machine seen seized, down or under repair only through a CMMS connector, Claude adds a line in the same form. If the engine printed none, Claude names each machine whose records say so and then writes: "Follow your plant's lockout procedure before anyone works on a machine. This is not a safety assessment, and a machine this report does not name is not cleared."